Which interface a Windows application implements to push raw data into a Zoom meeting depends on the kind of media. To send screen share content, it implements the virtual share source, `IZoomSDKShareSource`. Audio goes through a virtual microphone, which is `IZoomSDKVirtualAudioMicEvent`. Video goes through a virtual camera, which is `IZoomSDKVideoSource`. The Zoom plugin in the anthropics/knowledge-work-plugins repository names these three as the Zoom Meeting SDK's "send" interfaces.